**Those `spiffe://` strings in our SPIRE setup: what are they, and how does one end up in the token sent to Anthropic?**

Each is a SPIFFE ID, the stable identity URI that SPIFFE assigns to every workload. The format is:

```text
spiffe://<trust-domain>/<path>
```

When a workload asks through the Workload API, SPIRE issues that identity on demand as a JWT-SVID. Despite the name, a JWT-SVID is an ordinary signed JSON Web Token (JWT), and its `sub` claim holds the SPIFFE ID. For Workload Identity Federation with the Claude API, the workload presents this JWT-SVID to Anthropic's token-exchange endpoint, and your federation rule matches on the SPIFFE ID.